Email and role are the two properties by which Terraform can filter Users of an Anthropic organization. The email filter, `email`, takes one String, while the role filter, `roles`, takes a List of String. Neither one is required. Both are fields inside `find_one_by`, the nested attribute on the Anthropic Terraform provider's `anthropic_organization_user` data source.

```hcl
data "anthropic_organization_user" "member" {
  find_one_by = {
    roles = ["developer"]
  }
}
```